A team that wants to know whether its component library is consistent, complete and sensibly named can ask Claude for a report with specific improvement recommendations. The request that triggers this review is:

```
/design-system audit
```

Auditing is one of three jobs for the underlying command, which can also document or extend a system's components, tokens and patterns. That command, `/design-system`, comes with the Design plugin in Anthropic's `knowledge-work-plugins` repository on GitHub.